Clients keep asking a career counsellor the same thing: how is Claude being used in jobs like theirs, and for what kinds of work? He is less interested in maps of countries than in data organised by profession and by task.

Two tools in the Anthropic Economic Index plugin deal with this side of the data. The tool for occupations is `econ_index_get_occupation_usage`, and the tool for work tasks is `econ_index_list_top_work_tasks`.

Both query the Anthropic Economic Index, a public dataset that tracks how Claude is used across countries, occupations, and tasks, measured from Claude conversations. A question about a profession belongs with `econ_index_get_occupation_usage`, while a question about the top work tasks belongs with `econ_index_list_top_work_tasks`. The counsellor gets both by adding the read-only plugin to Claude from the Claude marketplace on claude.com.